**Troubleshooting CLI sign-in for the Claude API**

These entries cover `ant`, the Claude Platform command-line tool, and the access token that `ant auth login` stores on your computer.

**The shell can't find `ant` after a Go install.**
The command `go install github.com/anthropics/anthropic-cli/v2/cmd/ant@latest` writes the binary to `$(go env GOPATH)/bin`, and that directory may not be on your `PATH`. Add it:

```bash
export PATH="$PATH:$(go env GOPATH)/bin"
```

If the install itself did not complete, check your Go version. Installing from source requires Go 1.26.11 or later.

**You signed in inside WSL, but code started from Windows doesn't find the sign-in.**
On Windows, `ant` can be installed in Windows Subsystem for Linux (WSL) with the curl install command. A sign-in made in WSL is found by code that runs in WSL, so start your program there too.

**The SDK authenticates, but cURL doesn't.**
The SDKs look up the stored token on their own. With cURL you send it yourself, on every request, by adding this option:

```bash
-H "Authorization: Bearer $(ant auth print-credentials --access-token)"
```

**You expect the token to be stale.**
Usually nothing needs doing. Whenever `ant auth print-credentials` runs, it checks for a token that has expired or is close to expiring and renews it before printing.

**`ant auth print-credentials` warns that it couldn't renew the token.**
Sign in again:

```bash
ant auth login
```